An engineering director has finished a small trial of an AI coding tool with two teams and now has to tell her board whether large companies actually go further after a trial or quietly stop there. She wants an example of a big organization deciding to widen access.

Anthropic's customer case study on Rakuten, a Japanese technology company with over 70 businesses and thousands of developers, gives one. According to the case study, Rakuten's leadership committed to scaling access to Claude Code, Anthropic's AI coding tool, across its massive developer organization, and it made that commitment following successful pilot implementations. The order is worth noting: the pilots came first, and the commitment to scale followed their success. The case study describes a commitment by leadership; it does not say that the rollout to every developer was already complete.